Every hour or so, the product owner of a hiking-trail recommender gets another message: may I run the next speed test? The contractor has five timed comparisons planned against the Claude API, each one billed, and has been asking permission for them one by one. When latency testing needs several billed runs, the practice is to get one overall budget approved, not a yes per run. The contractor totals the expected cost from the app's token counts and current Claude API pricing, then asks once. The approved budget covers every run inside it and nothing beyond it, so a sixth comparison that would overshoot needs a new yes. Each run still gets its one-line statement of what will run, request count, rough duration, credential variable and base URL.